Different people at a plant hold different answers about a system connection. The person making the request knows what the data is for and how fresh it must be. An ERP administrator can state the version, the hosting and whether the licence includes API access, while an MES developer can say where the data lives and whether hours are measured or backflushed. Those are the example recipients for the three first questions, each labelled with who answers it, that Claude is told to ask in place of a questionnaire under the Claude for Manufacturing plugin's `custom-connector` skill.